The Model Context Protocol (MCP) is how Claude connects to everyday tools and apps. Once a user enables connectors, Claude can pull context directly from apps such as Messages or Notes and save organized information back into them. The user does not have to copy text out, paste it into a chat, or switch between tools. For Messages and Apple Notes specifically, the connection runs through extensions of Claude for Desktop on a Mac.